A startup founder drops a spreadsheet from his blockchain accounting tool into a Claude Code session and types only "any issues?" He wonders whether he needs a special command to get a proper review.

With the TRES Finance plugin for Claude Code, that phrase is one of the listed triggers for the tres-report-analyzer skill. The skill is meant to trigger when a user uploads a .xlsx file that came from TRES Finance and asks to "analyze", "summarize", "review", "check", "audit", "look at" or "walk me through" it, or asks "what does this show", "any issues" or "anything interesting".

A second trigger covers any uploaded Excel file when the user mentions TRES, reconciliation, balances, transactions, cost basis, roll forward or ERP sync. The founder's upload combined with his short question fits the first trigger.